Five workloads at a regional radio network get identity tokens from the same provider. One of them, a playlist-notes writer, keeps getting refused by the Claude API for presenting a token twice, and its owner proposes relaxing the rule for that one job.

The control involved is `check_jti`, a setting on a Workload Identity Federation issuer (the registered identity provider whose JWTs are exchanged for Anthropic tokens). It supplies replay protection: by default, an identity token carrying a `jti` claim can be exchanged only once. Because the setting belongs to the issuer, disabling it removes replay protection for every federation rule on that issuer, so the other four workloads would lose it too. The owner should first mint a fresh JWT for each exchange or rotate the token file more often. Turning `check_jti` off is a last resort for a token source that cannot rotate often enough.